**I'm new to OAuth. My Zoom Contact Center app has users sign in, and I gather it needs a callback address. What do I call that setting, and where does the value come from?**

Call it `ZOOM_REDIRECT_URI`. In the Contact Center environment variable reference that comes with the Zoom plugin (in Anthropic's knowledge-work-plugins repository, under `partner-built/zoom-plugin`), that key holds the OAuth callback URL. The reference ties it to one situation, the user OAuth flow, which is the case you describe. To find the value, go to Zoom Marketplace -> OAuth redirect/allow list. That is a different location from App Credentials, where `ZOOM_CLIENT_ID` and `ZOOM_CLIENT_SECRET` are found.